The `already installed globally` message from `/plugin install` in Claude Code doesn't appear for every plugin that is already present. It applies to plugins installed at user scope or by managed settings. A plugin installed only at project scope or local scope doesn't trigger it. Claude Code lets you install that plugin at user scope as well, which makes it available in your other projects.